**So I clicked the "+" button, picked Research, and the blue indicator is sitting right there, but Claude just answered me without seeming to research anything. Did I do something wrong?**

When Research is enabled and Claude doesn't seem to be researching, you can steer it by asking for the tool directly. Start your prompt with "Claude, please use the research tool to…" and finish with your task. For example:

```
Claude, please use the research tool to compare venues for our team offsite.
```

Confirm as well that web search is turned on, because Research can't function without it. Research is available on paid plans (Pro, Max, Team, or Enterprise) in Claude on the web, Claude Desktop, and Claude Mobile.